A Java service that keeps its project, location, workspace ID, and base URL in environment variables needs a way to feed them to the client for Claude Models on Google Cloud (Anthropic managed). It may also depend on Application Default Credentials for its Google access token. One call in the Java SDK picks up both the credentials and those variables:

```java
GoogleCloudBackend.fromEnv()
```